**Q: I'm on Claude Pro and my company is switching us to Team. Do I lose anything, like Claude Code or my choice of models?**

The Claude Team plan includes everything in Pro, even on a Standard seat. You keep access to all available models and to Claude Code, which lets you delegate coding tasks from concept to completion directly from your terminal. Cowork is included, as are projects, knowledge bases and collaboration features. The context window is 200k, enough room for long documents, complex topics and multi-step conversations. Priority access during high-traffic periods and early access to new features carry over too, and the per-session usage allowance is larger than Pro's.